A museum's audio-guide scriptwriter, a PHP application, has a tracer provider ready, meaning the OpenTelemetry object that produces spans for traced operations. Its developer wonders whether the provider must be handed to the Claude client by hand, or whether it can be set once at startup.

Global registration through `OpenTelemetry\SDK\Sdk` covers this for the Anthropic PHP SDK. The builder receives the provider and a propagator, and `buildAndRegisterGlobal()` finishes the chain. After that, the `Anthropic\Client` is constructed as a bare `new Client()`, without any tracing arguments:

```php
use Anthropic\Client;
use OpenTelemetry\API\Trace\Propagation\TraceContextPropagator;
use OpenTelemetry\SDK\Sdk;

Sdk::builder()
    ->setTracerProvider($tracerProvider)
    ->setPropagator(TraceContextPropagator::getInstance())
    ->buildAndRegisterGlobal();

$client = new Client();
```

This startup code needs to run ahead of the first scriptwriting request that should show up in traces.